**Decision guide: pause, reset or go incognito in Claude's legacy memory**

A small number of Claude Team and Enterprise organizations still use the legacy memory experience, in which Claude summarizes your chat history into a memory summary. If you want Claude to stop remembering, the right tool depends on how much should stop and whether you want the old memory back. Clicking the memory toggle in Settings > Your Claude (or Settings > Capabilities in the older layout) presents the first two choices.

**A temporary break: "Pause memory."** Existing memory stays stored, but Claude neither uses it nor adds to it. Chats held during the pause are not summarized into memory later, even after you turn the feature back on.

**A clean slate: "Reset memory."** Every memory is deleted permanently, project memories included. Once you click "Reset memory," the action cannot be undone, and re-enabling memory starts from scratch. If you want a backup first, Claude supports exporting your memory for backup or migration, as well as importing memories from other AI assistants. That transfer feature is experimental and still in active development.

**One conversation only: an incognito chat.** Start a chat outside of a project and click the ghost icon in the upper right corner. The chat is saved to neither memory nor chat history; close it when you want Claude to remember conversations again. Incognito chats exist on all plans: Free, Pro, Max, Ultra, Team and Enterprise. In Team and Enterprise organizations, owners can still reach them through data exports, and they fall under existing data retention policies, with retention of at least 30 days for safety purposes.

One side effect belongs in the decision: turning memory off also hides your monthly recap.